**A late retry leaves something behind**

Three days after a storm knocked its servers offline, a marina berth-management tool finds an unfinished job: an unlink by `user_profile_id` that had returned `503`.

Timing matters here in Claude Platform OAuth, a Beta Service. After a `503` from the revocation endpoint, a request with `connection_id` can be retried at any time, while one with `user_profile_id` should be retried within a day. Past that day, the `user_profile_id` retry still ends the profile's active connections. It doesn't revoke what's left of the connections that the failed request already ended, such as their OAuth tokens.

To clear those leftovers, the tool sends each stored `connection_id` (an `ocon_` ID) to `https://auth.claude.com/v1/oauth/revoke`, one ID per request, along with client authentication. Its job runner should schedule future `user_profile_id` retries with backoff and a new client assertion, inside the one-day window.